**Why is `stop_reason` null in my streamed Claude message?**

*I read `stop_reason` off the message object in `message_start`, and it's null. The `content` is empty too. Where are the real values?*

You're reading the opening snapshot. In a basic Messages API text stream, `message_start` holds a message with `"content": []`, `"stop_reason": null` and initial usage such as `{"input_tokens": 25, "output_tokens": 1}`. The content then arrives through the content block events. The stop reason comes near the end, in a `message_delta` event, which reports top-level changes to the message:

```sse
event: message_delta
data: {"type": "message_delta", "delta": {"stop_reason": "end_turn", "stop_sequence": null}, "usage": {"output_tokens": 15}}
```

Read `delta.stop_reason` from that event. Token counts in its `usage` field are cumulative, so don't add them up across events.